**Rules for the `[1m]` suffix in Claude Code**

`[1m]` is a suffix on a model ID that selects the 1M-token context window in Claude Code. The provider never receives it, because Claude Code removes the suffix before sending the ID. It belongs only on IDs whose underlying model supports 1M context. On Amazon Bedrock, Google Cloud's Agent Platform, and Microsoft Foundry, the suffix has to be added in each variable that names Opus 4.6 or Sonnet 4.6 to get the 1M window, for example `ANTHROPIC_DEFAULT_OPUS_MODEL='claude-opus-4-6[1m]'`.